The founder of a small developer-tools startup is deciding whether to run every feature on one large model or to spread features across several, and he worries about his bill. Sourcegraph's experience with Cody, its AI coding assistant, is one reported example of using several. According to Anthropic's Sourcegraph case study, each model in the Claude 3 family (Haiku, Sonnet and Opus) was optimized for a different level of speed and intelligence, and each excelled at different functions within Cody. The case study said this helped Sourcegraph keep its costs low without compromising quality. In Cody, Claude 3 Sonnet was the free plan's default, Claude 3 Opus was available to Pro and Enterprise users, and Claude 3 Haiku was an option where rapid responses were critical.